**"adaptive thinking is not supported on this model" from the Claude API**

*I thought every Claude model with thinking accepted the adaptive type. Why does mine say otherwise?*

```text
adaptive thinking is not supported on this model
```

Some models don't have it. Adaptive thinking is the mode in which Claude can skip reasoning on requests that it can answer directly. This 400 `invalid_request_error` means that the model you called offers only extended thinking, and extended thinking is deprecated.

The lasting fix is to switch to a model with adaptive thinking. If you can't switch yet, use extended thinking on the current model in the meantime. To check what a model accepts, read `capabilities.thinking.types` from the Models API.